"HWND hijacking" is the label that the Zoom plugin's Custom UI architecture page rejects for Custom UI mode in the Zoom Meeting SDK for Windows (an HWND is a Windows window handle). By that page's account, the SDK creates child windows inside the app's parent window and renders into those children with its own D3D (Direct3D) pipeline. The app's window and its WndProc, the window procedure that handles messages, remain untouched.